**Quick check: two things are both called a "console." Is the one on my self-hosted Claude Managed Agents server the same product as the Claude Console?**

No, they are separate. The Claude Console lives at platform.claude.com. The console on your server is a webpage that your self-hosted Claude Managed Agents server serves itself, at the same address as its API, for example `https://cma.example.com/`.

The practical difference is scope: the console on your server shows only what is on that server. The agents, sessions, environments, credential vaults, memory stores, and skills you see there are the ones that server holds, so anything that isn't on that server won't appear in it.